A slow answer to a mid-run question is possible behavior in Claude Managed Agents when async tools, a beta feature, are in use. While the agent's scripts are open, two timings can occur: the agent picks up the incoming text and answers before the scripts finish, or it gets to the text at a later point. The answer can also be held up until a script produces output. This timing applies to the `user.message` event that the client sends while scripts are open.